Notifying a user twice about the same idle session is the kind of bug that retried deliveries of Claude Managed Agents webhooks can cause. The fix is to remember which events were already processed and, on a repeat, return an acknowledgment such as 204 while skipping the work. The value to remember must stay constant across delivery attempts, which is true of `event.id`, since it belongs to the event. In Python with Flask, where `seen_event_ids` is your own set:

```python
if event.id in seen_event_ids:  # retry of a handled event
    return "", 204
seen_event_ids.add(event.id)
```